**Which beta name and version date to send for a memory version**

`agent-memory-2026-07-22` is the beta name used in the example requests that fetch a memory version (one recorded change to a memory) from the Claude API, and `2026-10-21` is the version date alongside it. The beta name travels in the `anthropic-beta` header, which accepts an array of names, and the date in `anthropic-version`. The beta Retrieve a Memory Version endpoint treats both headers as optional, as it does a third one, `anthropic-workspace-id`.